# Respond mode in the ip-legal takedown skill

A content owner whose material has been removed, and whose service provider reports a DMCA §512(c)(3) notice, can run `/ip-legal:takedown --respond`. The command comes from the takedown skill in the ip-legal plugin of Anthropic's claude-for-legal repository. It triages the notice in four steps: read it, assess it, present four options with a recommendation, and write a memo.

Reading is extraction. The skill has Claude pull out the sender (entity, signer, address, email), the platform that gave notice, the work the sender claims, the URLs or identifiers said to infringe, and the date of the takedown or notice. It also asks whether the notice meets §512(c)(3) on its face, and flags missing elements, because "a defective notice is not a proper notice."

Assessment consists of five questions. Does anything authorize the use, such as a negotiated or implied license, Creative Commons terms, a prior settlement or an assignment? Is it fair use under the four factors walked per *Lenz*? Is the notice defective? Did the host comply with §512(g) by giving notice and an opportunity to counter? Is the sender a troll, with a repeat pattern of overbroad takedowns on the platform?

The options are comply, counter-notice, engage the sender, and ignore. One is recommended with two sentences of rationale.

The memo is saved at `<matter-folder>/takedown/inbound/<slug>/triage.md` and covers the notice, the assessment, the options, deadlines and immediate actions: legal hold, business impact, matter logged and counsel assigned. It is labelled attorney-client and/or work-product material, which must not be forwarded outside the privilege circle or attached to counter-notice submissions without scrubbing. Its header calls it triage and not a legal merit opinion, and counsel confirms the recommendation before anyone executes it.